**Which model the July 2023 examples named**

Example code for the API in the Anthropic TypeScript SDK was updated on 2023-07-11 so that it pointed to a particular Claude model. That model was claude-2, and the update shipped in version 0.5.4. About a week later, on 2023-07-19, version 0.5.7 added a flexible enum to the model param, the parameter where a model name such as claude-2 goes.